When an Etsy seller wants to know what Etsy takes from an order, or how much of it they keep, five fee types come into the answer: listing, transaction, payment processing, regulatory and Offsite Ads. The Product Pricing for Etsy plugin in the Claude marketplace has a skill that works out all of these, along with the order's profit, according to country. That skill is called `calculate-etsy-fees`.